Visit-by-visit timing for a trial's procedures belongs in the Schedule of Activities (SoA), Section 1.3, according to the protocol template in the clinical-trial-protocol skill of Anthropic's anthropics/healthcare repository. Fine procedural detail can likewise be left to a MOP or SOP, documents kept apart from the protocol. What remains for the safety discussion is a high-level account of each procedure, a note of any variability-reducing approach such as centralized laboratory assessments, and, where appropriate, a statement that qualified personnel carry out the evaluations. This division of content is described in Section 8.2, Safety and Other Assessments.